**Keeping the Sentry autofix agent's tool permissions correct after an update**

Five Sentry MCP tools enabled with **always allow**, and every other Sentry tool disabled: that is the state the Sentry autofix quickstart (`managed-agents/sentry-autofix` in `anthropics/claude-quickstarts`) expects its agent to be in. Only Sentry's read tools plus Seer, Sentry's root cause analysis, are enabled, which keeps the agent from resolving or reassigning issues itself. According to the README, the place to confirm this state is the Managed Agents Console, and the time to confirm it is after a new agent version has been published with `ant apply`.